**Q: My MCP server put a link in a form field, and the client showed it as dead text. Isn't that a client bug?**

The client is following the recommendation. In the Model Context Protocol 2026-07-28 specification, elicitation has a form mode for structured data and a URL mode for sending users to external pages. Servers SHOULD NOT include URLs intended to be clickable in any field of a form mode request. Clients, for their part, SHOULD NOT render URLs as clickable in any field of an elicitation request.

The single exception is the `url` field of a URL mode request. Even there, the client MUST show the full URL, obtain explicit consent before opening it, and open it so that neither client nor LLM can inspect the content or inputs.